The review command of the CodeRabbit plugin for Claude Code is:

```
/coderabbit:review
```

It supports several scopes, meaning different sets of changes to examine. A user can review all changes, only committed changes, or only uncommitted changes. A fourth option compares the code against a specific branch, with `main` given as the example in the plugin's Claude marketplace listing. The plugin works within any Git repository.